A `global.anthropic.` prefix and a `-v1:0` suffix wrapped around a dated Opus name indicate a Bedrock-style model ID. Code that uses the InvokeModel or Converse API on the `bedrock-runtime` endpoint needs that format, because the Claude API ID `claude-opus-4-5-20251101` is a different string. For the deprecated Claude Opus 4.5, the complete Amazon Bedrock ID is `global.anthropic.claude-opus-4-5-20251101-v1:0`.